Naming the customer's bucket once isn't enough when attaching it to an already linked workspace, one bound to that customer's user profile, for Enterprise Frontier Safeguards (EFS). The Admin API attach request needs the identical bucket in two places. Those places are `safeguards_storage` and `transcripts_storage`. A Java or PHP developer sets `safeguardsStorage` and `transcriptsStorage`, while a Go or C# developer sets `SafeguardsStorage` and `TranscriptsStorage`.